After a disabled Claude API key is successfully turned back on, the HTTP 200 response describes the key itself. An example response reports `"status": "active"` and `"type": "api_key"`, and it also carries `id`, `created_at`, `created_by`, `expires_at`, `key_type`, `name`, `partial_key_hint`, `principal` and `scope`. This structure is the `APIKey` object, the return value of the Enable API Key endpoint at `POST /v1/organizations/api_keys/{api_key_id}/enable`.